PDF support on the Claude API rasterizes pages into images server-side, at dimensions you don't control. That excludes PDF uploads from rescaling Claude's coordinates afterward, a method that starts from the pixel width and height of the uploaded image to work out the size Claude processed. Coordinates returned for a PDF page can't be reliably mapped back onto it. To locate content in a PDF, rasterize the pages to images yourself and resize them to fit the model's limits before sending.